**Calling `app.downloadFile` where Claude offers no downloads**

Downloads aren't available everywhere that Claude can display a view, meaning one rendered instance of an MCP App (the interactive UI of an MCP server). Each time a view starts, once `app.connect()` resolves, its script should test `app.getHostCapabilities()?.downloadFile`, then show the export control if the value is set or offer something like copyable text if it isn't. A script that skips the test and calls `app.downloadFile` (`@modelcontextprotocol/ext-apps` 1.1.2 or later) in a place without downloads sees the promise reject with code `-32601` and the message `Method not found`.